**Sorting exercise: which of a tutoring agent's notes belong in memory**

A language-tutoring agent on Claude Managed Agents produces many notes in one lesson. When the session ends, the state it built up is gone, and the next session starts fresh by default. Anything needed next week has to go into a memory store, a beta feature consisting of a workspace-scoped collection of text documents optimized for Claude.

| Note | Keep it? | Reason |
|---|---|---|
| The learner wants corrections at the end of a reply | Yes | User preference |
| The course marks stress with capital letters | Yes | Project convention |
| The agent once taught an outdated verb form | Yes | Prior mistake |
| The exam covers chapters 1 to 6 | Yes | Domain context |
| Scratch work for today's quiz | No | Later lessons do not need it |

The four kept notes match the kinds of knowledge that memory stores are meant to carry between sessions.

**How to file them.** Four short documents at paths such as `/preferences.md`, `/notation.md`, `/past_errors.md` and `/exam_scope.md` are better than one growing file. A single memory is limited to 100 kB, or roughly 25k tokens, while a store accepts up to 10,000 memories. Many small files with one focus each is the recommended layout.

**What "gone" does not mean.** The agent's loss of context at the end of a session is separate from data retention. Sessions are stateful resources, and their transcripts stay stored until the developer deletes them. Memory stores are not eligible for ZDR, apart from self-hosted Managed Agents under Legacy ZDR.